**RFC 9207 Section 2.4 validation in MCP**

RFC 9207 Section 2.4 defines the check that a client performs on the `iss` (issuer) parameter of an OAuth authorization response. The Model Context Protocol (MCP) authorization specification, version 2026-07-28, makes that check mandatory for MCP clients that follow its HTTP authorization flow, and it fixes the timing. The client MUST run the validation on receiving the authorization response, before it transmits the authorization code to any token endpoint. The token request comes only after this step.